Anthropic's workshop "Claude Code, Level 1: From Ticket to Pull Request" puts attendees into Claude Code on a real codebase, which Anthropic contrasts with a to-do app. The code is a fintech merchant console that attendees have never seen before, and the work comes from a real ticket. Claude Code experts join the call, where they answer questions and unblock anyone who gets stuck.